An upgrade plan at a board-game publisher rests on a guess. The developer sees **Tunnels** in the company's claude.ai **Organization settings** and concludes that the company is cleared to move its rules-database link to the current release.

That page proves less than he thinks. MCP tunnels in Claude Enterprise connect private Model Context Protocol (MCP) servers to claude.ai, and Anthropic grants access per organization. After access is granted, **Tunnels** shows up in **Organization settings** for Owners, meaning members who hold the Owner or Primary Owner role. However, organizations that took part in the claude.ai research preview have the page already, and the publisher is one of them.

A research preview organization still has to ask for access before it upgrades. The request goes to the Anthropic account team with the organization ID, and the upgrade waits until Anthropic has turned access on.